`check_upgrade_status` is one of the tools in Website Auditor, a Claude marketplace plugin for AI visibility checks and site audits. The tool reports your standing, and it works with any valid key. The plugin's listing mentions it together with the subscription terms, under which auditing your own site needs a Website Auditor subscription at $10/month.